Sequential workflows are one of two patterns described in the workflow patterns reference (`workflows.md`) of the skill-creator skill in Anthropic's anthropics/financial-services repository. The pattern is meant for complex tasks, and its advice is to "break operations into clear, sequential steps." The reference adds that it is often helpful to give Claude an overview of the process towards the beginning of SKILL.md, the file in which the skill's workflow is written.